Per-user Claude Code reporting for an API organization on the Claude Console comes in two forms. To look at spend and lines accepted for each member, use the Console dashboard. To pull daily per-user metrics from code, authenticate with an Admin API key and call the Claude Code Analytics API. That API is distinct from the Enterprise Analytics API, which serves the Claude Enterprise plan.